**Can I turn the feature on first and restrict it afterward?**

*I've run plenty of rollouts, and I normally flip the org-wide switch and then sort out permissions. Any reason not to do that with role-based permissions on Claude Enterprise?*

Yes, so reverse your usual order. If you enable a feature at the organization level before members have been moved to the Custom role and given appropriate custom roles, there's a brief window in which some of them could use the feature through their previous role.

Always finish the groundwork first: create the custom roles, create or sync the groups, assign roles to groups, add the members, and set each member's organization role to Custom. Enable the feature for the organization only after all five of those steps are complete.